Twenty percent separated two Opus price pairs on September 22, 2026. The higher pair, $5 / $25 USD per million tokens (MTok), belonged to Claude Opus 5. The lower pair was $4 / $20 USD per MTok, each number being four-fifths of its counterpart. That lower price was the launch price of Claude Opus 5.5, requested with the model ID `claude-opus-5-5`.